# The Get File Metadata endpoint of the Claude API

The Files API within the Claude API includes an operation for looking up the details of one File. It is called Get File Metadata, and it uses the HTTP method `GET` on this path:

```
GET /v1/files/{file_id}
```

The segment in braces is a path parameter, meaning a value that is written into the URL itself. Get File Metadata has exactly one of these, `file_id`, which is a string holding the ID of the File. Because the URL carries a single ID, a call describes a single File.

Two request headers are defined for the endpoint. Both take string values and both are marked optional:

| Header | Type | Optional |
|---|---|---|
| `anthropic-version` | string | yes |
| `anthropic-workspace-id` | string | yes |

A successful call returns a `FileMetadata` object. Anthropic's example of a 200 response has eight fields: `id`, `created_at`, `filename`, `mime_type`, `size_bytes`, `type`, `downloadable` and `expires_at`. In that example `size_bytes` is a number, `downloadable` is a boolean, and the other six are strings, with `created_at` and `expires_at` holding timestamps.

A developer who already has a File's ID and wants its name, MIME type or size in bytes can therefore put the ID in place of `{file_id}`, send the `GET` request, and read `filename`, `mime_type` or `size_bytes` from the `FileMetadata` object that comes back.